Comparing Claude Opus and Sonnet on real work takes two recent tasks, one bounded and one long and multi-step. Decide what a good result looks like before running anything. Give both models the same prompt and files, in a new chat, at the default effort. Keep going until the result is usable, and count the follow-up turns or retries. If both models took about the same number of turns, keep the usual one. If one needed fewer turns or found something that matters, use it for that kind of work.